Point a browser at the address where your self-hosted Claude Managed Agents API listens, and by default a webpage is served there. That page shows only the things held on this one server. It is the server's own console, which is a separate product from the Claude Console found at platform.claude.com, even though both carry the word "console" in their names.